About $0.011 USD per passed attempt, with 93% of attempts passing, was Anthropic's result on a 79-task Claude Managed Agents task set, measured in a single run at `medium` effort. The model behind those numbers is Claude Haiku 5.5. It is the Claude model suited to high-volume and latency-sensitive jobs, provided that the outputs are checkable.